To keep things friendly, Samir made his hospital supplier's proxy replace every provider failure with one generic "Something went wrong" message. Since then, colleagues say that very long conversations in the desktop app hit a dead end instead of recovering.

Claude Desktop on 3P (third-party) relies on the original error. When the provider rejects a request, the LLM gateway, which is Samir's proxy, must forward the provider's status code and error body unchanged. This affects recovery from too-long errors and from rejected thinking blocks. Where the provider's too-long error is the trigger for compaction, the session compacts (summarizes) the conversation and retries only if that error reaches it unchanged. On models with preserved thinking, an unchanged rejection lets the session remove the earlier thinking blocks and retry. Samir should drop the generic message for provider rejections and relay both the status code and the body untouched.